**Q: What order does Anthropic's initiating-coverage skill follow when building a discounted cash flow model?**

The skill's valuation reference, `valuation-methodologies.md` in the equity-research plugin of Anthropic's financial-services repository, breaks a discounted cash flow (DCF) analysis into eight steps:

1. Analyze historical financials.
2. Build revenue projections.
3. Project operating expenses.
4. Calculate unlevered free cash flow.
5. Determine terminal value.
6. Calculate the weighted average cost of capital (WACC).
7. Discount the cash flows to present value.
8. Calculate enterprise value and equity value.

Terminal value is set in step five and the discount rate in step six, and both feed the present-value calculation in step seven.